**Line budgets for subsections 8.3.4 to 8.3.9 of a generated protocol**

Eighty lines, the largest allotment among subsections 8.3.4 through 8.3.9, go to Serious Adverse Event Reporting (8.3.6). Time Period and Frequency for Event Assessment and Follow-Up (8.3.4) and Adverse Event Reporting (8.3.5) each get 50 lines. Reporting of Pregnancy (8.3.9) gets 40, while Reporting Events to Participants (8.3.7) and Events of Special Interest (8.3.8) get 30 apiece. Claude receives these budgets from `04-protocol-operations.md`, the Step 4 file of the clinical trial protocol skill that Anthropic publishes in its life-sciences repository on GitHub.